The `claude-code/mods/` subdirectory of anthropics/claude-code-playground, a GitHub repository from the Anthropic DevRel team, holds mods. The README of the `claude-code/` directory defines mods as "plugins that change what Claude Code does or draw their own UI". It is one of five subdirectories of Claude Code setups, all of which the README describes as personal setups shared as-is, not recommendations.